A data-cleaning service has an admin button that removes a tool from an agent's current job. The developer wants the button to work even when someone presses it while the agent is busy.

Claude Managed Agents sets a condition on this: a session, meaning one stateful interaction with an agent, must be `idle` before `sessions.update()` can change its `agent.tools` or `agent.mcp_servers`. The `idle` status means that the agent has stopped and is awaiting input, while `running` normally means that it is actively working. The button's handler therefore checks the status, interrupts a running session first, and sends the update once the session is `idle`.

Async tools add a caveat. With them, `running` can mean that the agent is only waiting for a call, and an interrupt ends that work. If the cleaning job uses async tools, the handler should weigh that loss before interrupting. The Python SDK method for the update is `client.beta.sessions.update()`.